An idea that fails on an older model can sometimes succeed, unchanged, when tried a couple of months later on a newer one. Before large language models (LLMs), repeating the same idea in this way was "the worst idea," because it was dysfunctional to keep retrying rather than learning. This contrast, offered as a general observation rather than a claim about a specific version, was drawn by Claude Code creator Boris Cherny while interviewing DoorDash's Andy Fang for Anthropic's Office Hours series.